**Q: Bare minimum domains for Claude for M365? No optional features.**

It depends on your configuration.

With Claude account sign-in and inference on the Anthropic API (1P), these are always required:

- `pivot.claude.ai`
- `claude.ai`
- `hcaptcha.com` and `*.hcaptcha.com`
- `assets-proxy.anthropic.com`
- `api.anthropic.com`
- `appsforoffice.microsoft.com`
- `ajax.aspnetcdn.com`

With Microsoft Entra ID sign-in and inference on an LLM gateway, Amazon Bedrock, Vertex AI, or Microsoft Foundry (3P), these are always required:

- `pivot.claude.ai`
- `claude.ai/api/`
- `appsforoffice.microsoft.com`
- `ajax.aspnetcdn.com`
- `login.microsoftonline.com`

A 3P deployment also needs the domains of its chosen inference path on top of that base. In either configuration, Outlook and MCP connectors add their own entries.